A ticketing company has a Java booking backend and a set of Go microservices. Both call the Claude API through hand-written HTTP wrappers, and the team lead will adopt a library only once it has a stable release.

Anthropic publishes official SDKs for both languages, and both are stable. The Java SDK and the Go SDK first appeared in alpha on December 17, 2024. The Java SDK went to beta on January 31, 2025 and reached its first stable release on March 31, 2025. The Go SDK entered beta on March 31, 2025 and had its first stable release on May 22, 2025. The team can replace its wrappers with the libraries at https://github.com/anthropics/anthropic-sdk-java and https://github.com/anthropics/anthropic-sdk-go.